**Same articles, different citations**

Identical help center articles can produce sentence-level citations in one Claude API request and whole-article citations in another. The text has not changed, only the way it was packaged. In the first case each article went in as a plain text document, which the citations feature splits into sentences. In the second, each went in as one chunk of a custom content document, so `cited_text` held the full article. The setting behind the difference is the document type chosen for each document block.